While wiring agent notifications into a real-estate listing tool, a developer considers inventing a password and appending it to the callback URL so that his server can tell real calls from forged ones.

Claude Managed Agents webhooks (beta) already provide a credential for this. When an endpoint is created in the Claude Console, it gets its own signing secret, 32 bytes long and prefixed with `whsec_`. The Console displays it only once, so copy it into secure storage at that moment.

Put the value in the `ANTHROPIC_WEBHOOK_SIGNING_KEY` environment variable. The Python SDK client picks it up from there and uses it when verifying deliveries:

```python
import anthropic

client = anthropic.Anthropic()  # reads ANTHROPIC_WEBHOOK_SIGNING_KEY from env
```

Calls to `client.beta.webhooks.unwrap()` on that client then check each delivery's signature, so his invented URL password is unnecessary.